A developer prototyped a code-review bot with Claude Mythos Preview on the Claude API, giving small diffs a light pass and large refactors a deeper one. Now the company wants to deploy it through a cloud provider and keep that behavior.

The light-versus-deep control is the effort parameter, which sets how many tokens Claude spends, through `output_config.effort` in the Messages API. Claude Mythos Preview supports effort on the Claude API, in both the Messages API and Managed Agents. It is missing from the effort model lists for Amazon Bedrock, Amazon Bedrock (bedrock-runtime), Claude Platform on AWS, Claude Models on Google Cloud and Microsoft Foundry.

That leaves two options. The bot can stay on the Claude API with Claude Mythos Preview, or it can switch to a model that the target platform lists for effort. Claude Opus 5.5, for example, appears on every one of those platforms' Messages API lists.